A limited-access Claude model can be used only by organizations verified through Anthropic's verification programs, one of which is the Cyber Verification Program. To request access, an organization applies to the program that covers its use case. Claude Mythos 5.2, Claude Mythos 5.1 and Claude Mythos 5 are listed as limited availability. Each Mythos version is priced the same as the Claude Fable model with the matching number; Mythos 5.2 and Fable 5.2, for instance, both cost $8 input and $40 output per million tokens.